Priya is building an MCP client for a render farm. Each job takes many minutes, and she needs a handle for checking on it later. She isn't sure whether her client should make up that handle or wait for the server to hand one out.

The Model Context Protocol proposal SEP-1686 (Tasks), created 2025-10-20, answered that question. It introduced a task primitive and a task ID that can be used to query a task's state and results, and it chose to have clients generate task IDs rather than having servers assign them. In that design, Priya's client creates the ID itself and sends it with the request.

SEP-1686 is preserved as a historical record of the experimental tasks feature shipped in the `2025-11-25` specification. The draft specification moves tasks into the `io.modelcontextprotocol/tasks` extension (SEP-2663), so the current specification holds the authoritative requirements.